**`save_tokens()` gets up to five tries after a successful refresh**

`save_tokens()`, your function that writes to the secret store, is the only step repeated when a Linked billing refresh succeeds but storing fails; the refresh itself is never sent again. Anthropic's Python sample for Claude Platform OAuth (beta) makes up to 5 attempts, sleeps `2**attempt` seconds between them, and catches `OSError` as a placeholder for your store's error type. If all five fail, it raises `RefreshOnHoldError` with `new_tokens` holding the tokens you must store.

```python
for attempt in range(5):
    try:
        save_tokens(connection_id, tokens)
        return tokens.access_token, tokens.expires_at
    except OSError:  # your secret store's error type
        if attempt < 4:
            time.sleep(2**attempt)
```